On her first day with Claude Code, a freelance web developer sees a long list of customization options and is tempted to configure all of them before writing any code. The recommended starting point is smaller: a CLAUDE.md file, the persistent context Claude sees every session, filled with her project conventions. Everything else can wait until a specific trigger appears in daily work.

Most teams add Claude Code extensions in roughly this order:

1. CLAUDE.md
2. An output style
3. Skills
4. An MCP server
5. A code intelligence plugin
6. A subagent
7. A hook
8. A plugin

Each step has its own signal. Typing the same opening prompt repeatedly points to a skill, for example, and a second repository needing the same setup points to a plugin. The order is approximate, so she adds each item when its trigger shows up.